During code review at a logistics startup, Yuki finds that a teammate has added a regular expression to a script that downloads files Claude made in chats. The pattern checks each file identifier against the shape of a sample id and skips anything that looks different.

That check should go. The Compliance API endpoint `GET /v1/compliance/apps/chats/generated-files/{claude_gen_file_id}/content` expects `claude_gen_file_id` to be handled as an opaque string, meaning a value that is passed along unchanged without being parsed or interpreted. The id `claude_gen_file_abc123` is only an example.

The ids come from `chat_messages[].generated_files[].id` in the response of `GET /v1/compliance/apps/chats/{claude_chat_id}/messages`, and the download endpoint accepts every id listed there. Yuki suggests copying each value straight from that field into the URL, because a home-made filter could drop ids that the endpoint would have accepted.